The Claude API's prompt caching pays off when one piece of context travels with many requests. A typical case is a large document, roughly 50KB, supplied as the `system` prompt while the user messages change from call to call. The first request is charged in full. Later requests pay less for the cached portion, at a rate that depends on the model. The saving comes from repetition, so the feature suits context that an application sends more than once.